**A colleague told me the AdisInsight connector for Claude is just a periodic snapshot of some pharma database. Is that right?**

That doesn't match how the connector is described. According to its Claude marketplace listing, AdisInsight gives Claude real-time access to its database, which is powered by Springer Nature. The listing calls it "the world's most comprehensive pharmaceutical drug and clinical trial intelligence database." Keep in mind that the "most comprehensive" wording is the listing's own claim. The data covers both drugs and clinical trials, which Claude reaches through tools such as `search_drugs` and `search_trials`.